**Activation of a customer's EFS bucket with the Admin API**

Activation is the Admin API step that follows your customer's confirmation that they ran the setup for their own Enterprise Frontier Safeguards (EFS) bucket on Claude Platform. You activate the customer's bucket the same way as you would activate your organization's own. Google Cloud Storage adds one condition: wait 10 minutes after the confirmation, so that the grants take effect, and then activate.